Anthropic's PDF skill previously struggled with non-fillable forms. On such forms Claude had to place text at exact coordinates, with no defined fields to guide it. Anthropic reported in March 2026 that evals, tests that check Claude does what is expected for a given prompt, isolated the failure. The company then shipped a fix that anchors positioning to extracted text coordinates.